**Our owner switched off Claude Tag read-only mode for one task. Is anything still protected?**

*Just checking, since she only needed it off briefly for a change the API couldn't make. Everything else stays locked, right?*

Nothing stays locked by the mode. Once an organization owner turns Claude Tag read-only mode off, it refuses no manual changes at all in claude.ai or Slack, and that lasts until an owner turns it back on. Meanwhile, a person's change stands until your scripts or Terraform configuration set the value again through the Claude Tag API. No endpoint reads the mode, so ask an owner to confirm its state in claude.ai. The Claude Tag API is in beta for Claude Enterprise organizations only.